**Q: My pods keep bouncing and they seem to be eating a lot of memory too. I've seen that the enterprise-devops sample plugin has a Kubernetes skill with troubleshooting tips. Where does it say to start?**

The Kubernetes Operations skill, part of the plugin-dev plugin's advanced plugin example in `anthropics/claude-plugins-official`, treats these as two common issues.

For high memory usage, it says to run `kubectl top pods` and look for pods near their memory limit. Its fix is to increase the limits or optimize the application.

For frequent restarts, run `kubectl get pods` and `kubectl logs <name>`, then look for liveness probe failures or OOMKilled. The skill's fix there is to adjust the health checks or increase memory.